Andre Thompson reviews developer tools before his company adopts them, and he wants a plain inventory of what an add-on actually puts on an engineer's machine. For SonarSource's SonarQube plugin in the Claude plugin marketplace, the list has six parts: the SonarQube CLI, an MCP Server, skills, hooks, slash commands and secrets scanning. Several of these have clear jobs. The hooks include PostToolUse hooks that run analysis after each file edit when Agentic Analysis is enabled, which requires SonarQube Cloud. The slash commands report things like quality gate status. Secrets scanning checks files and prompts before they reach the model. The CLI, MCP Server and hooks are installed or wired up during setup with `/sonarqube:integrate`. Andre records all six in his review.